When your own access check fails and no other runner should attempt the session, a Claude Code self-hosted runner on v2.1.330 or later can turn it away outright. The failure message reads `A script of this self-hosted environment refused the session`, and the end of your script's stderr is visible to the user, so keep secrets out of that output. Repositories added partway through a session bypass the script until a resume. The signal is status `108` from the `checkout` lifecycle hook:

```bash
your-access-check || { echo "Request access first" >&2; exit 108; }
```

Self-hosted environments are in public beta for Team and Enterprise plans.